Presien, which runs computer vision models on heavy machinery in construction and mining, achieved 24/7 autonomous monitoring after connecting its data to Claude. Anthropic's case study on the company puts the scale at thousands of machines and millions of data points, and states that this monitoring requires no manual review.